# Decision guide for Claude Approvals policy maintainers

You maintain `.claude/approvals.yml`, the policy file that Claude Approvals follows when it reports the **Claude Approvals** check on GitHub pull requests. Match the report that a teammate brings you to the response below.

**"The title is Nothing ran, not blocking: no file is covered."**
Approvals didn't evaluate that pull request. Decide whether someone should review the files that it changes. If so, the fix is yours: cover those files in the policy.

**"The title starts with (observe mode) and the result is neutral."**
Nothing is wrong. In observe mode the check ends neutral, and GitHub counts neutral as passing. Some cases still make it wait, fail, be withheld, or be missing.

**"My pull request edits a policy or classifier file, and the check is waiting, even in observe mode."**
Such a change can wait for one person. The author is allowed to be that person.

**"The same kind of pull request is failing."**
In observe mode, a change that breaks a policy or classifier file fails the check, so the edit needs correcting.

**"The check fails in observe mode because the default branch's policy file can't be used."**
It keeps failing until that file is fixed.

**"Can I rerun just `repo/change_risk` here?"**
The comment `@claude approvals rerun repo/change_risk` is for non-draft pull requests outside observe mode. On a fork's pull request, the latest commit must also be vouched for first.